spiffe-helper and a token provider are the two delivery routes for a JWT-SVID, the short-lived JSON Web Token that Idira Secure Workload Access (SWA) issues to a workload. With spiffe-helper, a current token sits in a file and the Anthropic SDK reads it from there. With a token provider, the SDK receives a function that fetches the token from the SWA Agent, so the JWT-SVID stays in memory. The provider route depends on a third-party SPIFFE library, and some languages don't offer it. Either way, the token is exchanged for an Anthropic access token through Workload Identity Federation.